A public library's developer wrote a timer that sends "please continue" every minute to the agent compiling summer reading lists, fearing that it would stall between drafts.

The timer can be deleted if the job runs as an outcome in Claude Managed Agents (beta). An outcome, started with a `user.define_outcome` event, states the desired result and a rubric for grading it. The agent then works on its own, iterating until it succeeds or runs out of iterations, and no `user.message` event is required along the way. The iteration limit is the optional `max_iterations` field, which defaults to 3 and allows at most 20.

Messages remain available for steering. If a librarian notices too many fantasy titles, the app can send a `user.message` event to the running session to direct the agent's work as it progresses.